Hot leads, new registrations, property views, questions, and requests for a showing or a valuation are the signs of buying or selling intent that Claude can surface for a BoldTrail user. An agent, team lead or broker who wants to know which people are displaying that intent gets the answer through the BoldTrail plugin, listed in the Claude marketplace.